**Q: People keep saying "roster" about Claude Managed Agents, and I can't find any parameter by that name in the Python SDK. What is it actually called?**

The field is `predefined_agents`. The roster, meaning the agents a coordinator can delegate to, is that list inside `subagents`, which sits inside the agent's `multiagent` block. The block is passed when you create the agent through the beta API:

```python
agent = client.beta.agents.create(
    name="Research assistant",
    model="claude-opus-5-6",
    multiagent={"type": "multiagent_20261001",
                "subagents": {"type": "enabled", "predefined_agents": [{"type": "self"}]},
                "workflows": {"type": "enabled"}},
)
```

Here the roster holds one entry, `{"type": "self"}`, which lets the agent spawn copies of itself. The SDK adds the `managed-agents-2026-04-01` beta header automatically, and multiagent needs no further header.